**Resources and deployments: how Claude in Microsoft Foundry is organized**

Claude in Microsoft Foundry is built on two levels. The outer level is the *resource*, which holds security and billing configuration. The inner level is the *deployment*, a model instance that your code calls through the API. Order matters: the Foundry resource comes first, and one or more Claude deployments are then created inside it.

A resource is provisioned in the Foundry portal at https://ai.azure.com/. You either create one or select an existing one, and it has to be in an Azure region where the model you want is available. Creating a Foundry project is another route, because a project creates a resource for you.

Each level contributes a name to your API calls. The resource name fills the `{resource}` slot in the endpoint, which has the format `https://{resource}.services.ai.azure.com/anthropic/v1/*`. That format is the same whether you authenticate with an API key or with a Microsoft Entra ID token. A resource called `example-resource` therefore serves requests under `https://example-resource.services.ai.azure.com/anthropic/v1/`. The deployment name, by contrast, goes in the `model` parameter of each request.

One resource can hold several deployments of the same Claude model, provided they have different names. This lets you manage separate configurations or rate limits for one model.

Network access is restricted at the resource level: you can add the Foundry resource to a private network, meaning an Azure Virtual Network.